A finance partner at a manufacturing company is reviewing next year's software budget. The company already has a spending commitment with Anthropic, and engineering has now asked for GitLab, the DevSecOps platform for planning, building, securing and shipping software. He wonders whether the request needs entirely new money or can draw on the existing agreement.

GitLab is available through the Claude Marketplace, and its listing there says: "If you have an existing Anthropic commitment, you can apply it here." The condition is that the organization already holds such a commitment, which his company does. As for the steps, the listing offers a "Request to buy" option and invites buyers to contact the team to find the right path for their organization. He can start there and raise the existing Anthropic commitment in that conversation.